**Three flat rounds and money left over. Keep going?**

*Hill-climbing my Claude-powered app against its eval. The score hasn't budged lately, but I haven't spent what I set aside. Is there a fixed round count I need to reach?*

The workflow behind `/claude-api hillclimb` doesn't impose a round count. Its loop (run the eval, read failures, change the codebase, rerun) has two natural end conditions: the score stops moving, or the budget runs out. A flat score is the first of them, so leftover budget doesn't oblige you to continue. Neither condition takes the decision away from you, though. How many rounds to run and when to stop remain your call, and the workflow is meant to ask you about them, with a recommended default, instead of assuming an answer.